**Q: `thinking_budget` in self-hosted Claude Managed Agents model entries: what unit, and which mode does it go with?**

The unit is tokens, and the server sends the budget with `thinking: enabled`.

Both fields belong to a model's entry in `models.settings`, the setting that holds changes to the server's built-in model catalog, keyed by model ID. The `thinking` field is the thinking mode that the server requests for the model, and it takes `enabled` or `adaptive`. Since `models.settings` is file only, neither field has an environment variable. For a model that's already in the catalog, leaving out `thinking` or `thinking_budget` keeps that field's built-in value.